Sandbox provisioning in Claude Managed Agents (beta) is triggered by session creation. Each session references an environment, and that environment's sandbox begins provisioning the moment the session is created. This holds even if the create request has no `initial_events`, in which case the agent has not been given any work yet. The benefit shows up later: the session's first tool call does not have to wait on the sandbox.